**Reviewing a teammate's Agent Skill. Its `description` lists the capabilities thoroughly and stops there. Should I approve it?**

Send it back for one addition: when to use the Skill. Claude matches each request against the `description` field in the Skill's YAML frontmatter to decide whether to trigger the Skill, so the field must state both what the Skill does and when it applies. A capability list covers only half of that.

The `pdf-processing` Skill shows the pairing. Its description opens with the what: "Extract text and tables from PDF files, fill forms, merge documents." It follows with the when: "Use when working with PDF files or when the user mentions PDFs, forms, or document extraction." Ask your teammate for a comparable second sentence.